**Q: I just cloned someone else's repo. Before I tell Claude Code to trust the folder, can I see which config it's going to pick up?**

Yes, on version 2.1.326 or later. That release, from November 16, 2026, improved the folder trust prompt, the question Claude Code asks about whether you trust a folder, so that it names the project settings files Claude Code will load. The list appears both when you launch Claude Code and when you change folders with `/cd`. One difference between the two matters for an unfamiliar repository: at launch, the prompt also marks the files that run commands. The release described that marking for the launch prompt only, so don't count on seeing it in the `/cd` prompt.